**How a user authenticated in a successful magic link sign-in**

A record of a successful magic link sign-in in the Compliance API feed (GET `/v1/compliance/activities`) can state the authentication method as "magic_link" or "unspecified", or leave it null. A parser should also handle a fourth case, the field being missing, because older activities may predate its introduction. The record is the `MagicLinkLoginSucceeded` object, of type `magic_link_login_succeeded`, and the optional field is `auth_method`.